`client.files.download`, combined with `Buffer.from` and `fs.promises.writeFile`, saves a Claude Files API file to disk. The download yields a response, its array buffer is wrapped in a `Buffer`, and that buffer is written to `output.txt`. The code targets the Anthropic TypeScript SDK at version 0.119.0 or later and sends no beta header.

```typescript
import fs from "fs";

const response = await client.files.download("file_011CNha8iCJcU1wXNR6q4V8w");
const content = Buffer.from(await response.arrayBuffer());
await fs.promises.writeFile("output.txt", content);
```